**Briefing: what the ad-manager skill has Claude say when data falls short**

The ad-manager skill, part of Anthropic's Small Business plugin, sets out how Claude should handle gaps in ad data.

*A broken connection.* When a TikTok call or Zapier action fails, Claude is to state that the path is unavailable and continue with a CSV export, without looping on retries or stalling. It is also barred from directly calling any platform that lacks a native connector; those go through a built Zapier connection or a CSV.

*A missing column.* Claude names the gap, for example: "This export has spend and clicks but no conversion column, so I can tell you what traffic cost and nothing about what it produced." It then offers the export setting that adds the column. Columns that are present need care too, as currency symbols and thousands separators come through as text and must be removed before any arithmetic.

*Mixed result types.* One campaign's `Results` entry may count lead forms while another's counts page views. The `Result type` column is the one to check. If the export lacks it, Claude calls the results not comparable across campaigns and leaves them unsummed.

*Conflicting totals.* Ad platform numbers and CRM (customer relationship management) numbers are never merged into one published figure, since owners pass them on to partners and lenders.

*No tracking.* On accounts with no pixel and no conversion event, only clicks are measurable, and cost per click indicates just which creative drew attention. Claude recommends tracking before any budget change; without it, later advice rests on nothing.